A mobile app starts a login with a Claude account and needs to know when it has finished. One design has the app ask the company's server repeatedly until the outcome is ready. That design opens the door to another person signing in as the user, and the same risk applies to desktop and CLI apps. For signing in with Claude (beta), the rule is that a waiting app never fetches the result from the back end, with polling as the named example.